Before a script can read Claude's review result on a GitHub pull request, it needs a check run ID. Code Review, the managed service in which Claude reviews pull requests, reports through a check run, and the ID comes from listing every check run on the pull request's head commit with the GitHub CLI:

```bash
gh api repos/OWNER/REPO/commits/<commit-sha>/check-runs --jq '.check_runs[] | {id, name}'
```

The output pairs each `id` with a `name`, and the one to keep is named `Claude Code Review`. Older runs with that name on the same commit, such as one replaced by a **Re-run**, don't appear in the list; only the newest does.